Oskar, a fact-checker at a magazine, often hunts for a single obscure detail buried somewhere on the web. He wants to know if any test measures how well an AI agent does that kind of search.

BrowseComp does. The benchmark tests whether an agent can navigate many websites to find one specific piece of information that is deliberately hard to find online. Anthropic used it to evaluate dynamic filtering, the feature of its web search and web fetch tools in which Claude writes and runs code to filter results before reading them. In the evaluation published February 17, 2026, run with no other tools enabled, dynamic filtering raised BrowseComp accuracy from 33.3% to 46.6% for Claude Sonnet 4.6. For Claude Opus 4.6, accuracy went from 45.3% to 61.6%. Since Oskar's questions have one hidden answer, these are the figures closest to his work.